**My mod is called `first-mod`, but the Claude Code debug log says `first-mod@inline`. Did I get the name wrong somewhere?**

Your name is fine. In the Claude Code debug log, a mod loaded with `--plugin-dir` appears under its name followed by `@inline`. If you start a session like this:

```bash
claude --debug-file ./mod-debug.log --plugin-dir ./first-mod
```

the line confirming that the mod loaded reads like this:

```text
hooks module first-mod@inline loaded (worker, environment 2, tier user); events: session.start,tool.call,command.run,ui.render
```

Filtering the log with `grep first-mod` still matches that line, because the suffix comes after the name.